**Windows message loop in the Zoom Meeting SDK for Windows**

The Windows message loop is mandatory, not optional, in an application built on the Zoom Meeting SDK for Windows, according to the zoom-meeting-sdk-windows skill in the partner-built Zoom plugin. The reason it gives is that the SDK uses the Windows message pump to deliver callbacks. When the application runs no loop, the callbacks are queued but never fire. The skill's guide at `troubleshooting/windows-message-loop.md` explains why the SDK requires a `PeekMessage()` loop and how to implement it correctly.